Existing Model Context Protocol (MCP) Working Groups and Interest Groups had both a time limit and a fixed location for their charters. The time limit was within 8 weeks of the acceptance of SEP-2149, the Final Process SEP on group governance created 2025-01-15. Each charter also had to conform to the template from that SEP. The required location, listed in its reference implementation, was `docs/community/<name>/charter.mdx`.